A smart home voice assistant that calls the Claude API hit its response-time goal on the second day of testing, and the engineer wonders whether the numbers on screen can go straight to the team. They cannot yet. In a measured latency search (a staged, budgeted comparison of many speed changes on an eval), a met target ends the searching while the closing stages still run. The same holds when the plan is finished, or when only the held-back budget or time remains. The closing stages choose two results (the fastest eligible setup at no more than today's cost per task, and the fastest within the cost limit), remove each kept change once, and re-run the results in a fresh pass. The one exception is the user saying stop: then nothing more is billed, and the report gives what stands.